**Q: I've shipped forms for years and "Submit" has always seemed like the safe, standard button label. Surely the frontend-design skill is fine with it?**

"Submit" is actually the skill's example of what to avoid. Anthropic's frontend-design skill, in the claude-plugins-official repository, says that a CTA (call to action, such as a button) should state exactly what happens when someone uses it. Its illustration is "Save changes," not "Submit." The first label names the outcome, and the second leaves the person to work it out.

This rule follows a broader one in the same skill, which is to use active voice as the default in interface copy. For your forms, that means writing each button label around the specific result of pressing it.